**Worked example: finding who is over budget with the traditional tool loop**

The Claude Cookbook tutorial on Programmatic Tool Calling (November 24, 2025) starts from a baseline written in Python with `claude-sonnet-4-6`. The goal is to identify employees who exceeded their budgets, using three mock tools.

The work has a fixed order. `get_team_members` lists a department, and its description names the valid ones: engineering, sales and marketing. `get_expenses` returns one employee's line items for a quarter, and its description states that only those with status='approved' count toward limits. `get_custom_budget` comes last, after the totals show who passed the standard $5,000.

In the baseline, the application calls the Messages API with the query and a `tools` list of definitions. On a `tool_use` stop reason, it runs each requested tool, adds the output to the messages and calls the model again. A dictionary turns the requested name into a function:

```python
tool_functions = {
    "get_team_members": get_team_members,
    "get_expenses": get_expenses,
    "get_custom_budget": get_custom_budget,
}

response = client.beta.messages.create(
    model="claude-sonnet-4-6",
    max_tokens=4000,
    tools=tools,
    messages=messages,
    betas=["advanced-tool-use-2025-11-20"],
)
if response.stop_reason == "tool_use":
    messages.append({"role": "assistant", "content": response.content})
    tool_results = []
    for block in response.content:
        if isinstance(block, (BetaToolUseBlock, ToolUseBlock)):
            result = tool_functions[block.name](**block.input)
            tool_results.append(
                {"type": "tool_result", "tool_use_id": block.id, "content": str(result)}
            )
    messages.append({"role": "user", "content": tool_results})
```

Here `client` is `anthropic.Anthropic()`, and the snippet repeats inside a loop until the stop reason is `end_turn`. Every expense record lands in the messages, and one employee may have 100+ of them. Many calls, large results and a dependent final step make this task ideal for Programmatic Tool Calling, where Claude calls the tools from code in the Code Execution environment.